Whenever a role change fails, Fatima's nightly sync job writes only "request failed" and a status number to its log. The morning shift cannot tell what went wrong, and she wants the log to name the specific problem.

Her job calls the Claude API's Update Workspace Member endpoint, `POST /v1/organizations/workspaces/{workspace_id}/members/{user_id}`. This endpoint reports its specific error codes in the response body, as the value of `error.details.error_code`. Two codes are listed for it: `workspace_member_limit_exceeded` with HTTP status 400, and `sandbox_egress_restricted` with HTTP status 403.

Fatima changes the job to parse the body of a failed response and log `error.details.error_code` alongside the status. She also keeps a fallback branch, because Update Workspace Member, like any method of the Claude API, can return the general HTTP errors as well.